Priya runs engineering at a logistics company and has been asked whether her developers' coding-agent work can execute on servers the company already operates. Her teams use Claude Code, and she wants to know if that option exists yet and how mature it is.

It does. On August 6, 2026, Anthropic announced that self-hosted environments for Claude Code were in public beta. A self-hosted environment lets an organization run Claude Code sessions on its own infrastructure rather than on Anthropic-hosted infrastructure. The sessions then execute inside the organization's network. Priya can tell her colleagues two things: the feature moves session execution onto compute the company controls, and as of that August 2026 announcement it carried public beta status.